The founder of a travel-journal app worries that newcomers arriving from Claude will be asked to approve a sign-in before they have seen her site at all. She would like her own page to come first.

Claude's sign-in option for connectors allows this. The option is in beta and is for remote connectors with a Verified listing in the directory. After a person selects "Continue with Claude", Claude sends its authorization request, carrying `idp_hint=claude`, to the developer's authorization server. At that point the server can show its own page, such as a "Continue with Claude" page, before it sends the sign-in request to `auth.claude.com`.

The step is optional. With it, the person sees the travel-journal site first, then Claude's approval page, then the sign-up steps and permission screen. Without it, Claude's approval page comes first.